**Q: Our tech lead has `developer` in the Claude Console and manages our API keys fine. I figured that covered managing teammates too. Am I missing a setting?**

The limit comes from the role itself. In a Claude Console organization, `developer` covers the Playground and API key management, and user management isn't part of it. Only one organization role can manage users: `admin`. Consider what else the promotion brings before you make it, because `admin` also includes everything the other roles allow: Playground access, Claude Code, managing API keys and managing billing. None of the other four roles (`user`, `claude_code_user`, `developer`, `billing`) offers user management. This role set belongs to Console organizations; Claude Enterprise organizations use different roles.